**Changing how Claude Code shows clock times**

Someone who wants transcript-view timestamps in 24-hour UTC, or the clock at the end of a turn in 12-hour form, has had a setting for it since September 1, 2026. Version 2.1.257 of Claude Code, released that day, allowed 12-hour, 24-hour and 24-hour UTC displays as well as a strftime pattern. The settings it added for this were "Time format", whose key is `timeFormat`, and `timeZone`.